A page fails to load on `navigate`, and Claude's turn still lists `read_page` and `left_click` after it. An application handling the Claude API's `browser_toolset_20260801` calls itself must not run those two. It reports the `navigate` call with `is_error: true` and a description of what went wrong. It then answers `read_page` and `left_click` separately, each flagged `is_error: true` and carrying this text word for word:

```text
Not executed: an earlier action in this turn failed.
```